`user.interrupt`, the Claude Managed Agents event that halts a running agent, may have an empty ID in the current implementation. Looking one up by event ID can therefore fail. During troubleshooting, find it using its `processed_at` timestamp along with the IDs of the events around it. One case leaves nothing to find: an interrupt sent while the session is paused at its budget cap is never persisted.